Hana wrote careful instructions so that Claude would style her company's slide decks, but Claude doesn't pick them up when she asks for a presentation. The summary line at the top of her file says only "Brand stuff."

The line to rewrite is the `description` field in skill.md, the core file of a custom skill in Claude. This required field should state clearly what the skill does and when to use it. It is critical, because Claude uses it to determine when to invoke the skill. The maximum is 1,024 characters, which leaves room to be specific:

```yaml
description: Apply Acme Corp brand guidelines to presentations and documents, including official colors, fonts, and logo usage.
```

Hana should also confirm that code execution is enabled, since skills require it on every plan: Free, Pro, Max, Ultra, Team, and Enterprise.